# Worked example: tailoring Claude Code for one developer

Inês uses Claude Code on a wide monitor, prefers to read Portuguese, and works on a team that reaches models through Bedrock. She lists what she wants and matches each wish to a settings key.

| What Inês wants | Key she uses |
| :- | :- |
| Replies in Portuguese instead of English | `language` |
| A different role, tone, and output format from Claude | `outputStyle` |
| Prose that does not stretch across her whole terminal | `maxProseWidth` |
| Sessions that open on her preferred model | `model` |
| Model IDs mapped to the team's Bedrock ARNs | `modelOverrides` |
| No compaction of a long conversation while she is at lunch | `idleCompaction` |
| Plan mode's plan files in a folder of her choosing | `plansDirectory` |
| No built-in commit and PR instructions in Claude's context | `includeGitInstructions` |

All eight keys are accepted in any settings file: user, project, local, or managed. That leaves the placement up to her. Reading preferences follow her everywhere, so `language`, `outputStyle`, `maxProseWidth`, `model`, and `idleCompaction` go in her user file, `~/.claude/settings.json`. The team writes commits in its own way and shares the Bedrock mapping, so she proposes `includeGitInstructions` and `modelOverrides` for the project file, `.claude/settings.json`. Her plan folder matters for this one repository only, which makes `.claude/settings.local.json` the spot for `plansDirectory`.

One more wish remains: changing the attribution on her commits and pull requests. A colleague suggests `includeCoAuthoredBy`, but that key is deprecated, so she uses `attribution`, which hides or changes commit and PR attribution.